How much of an XML report should a developer write in advance? The question comes up at a furniture maker whose finance tool needs Claude's daily sales report to start exactly at the root tag.

Anthropic's sales-report example shows a pattern for Claude models that support prefilling, meaning text placed at the start of the `Assistant` turn. The full `<report>` template goes in the user turn. The prefill copies the template's first lines and stops in the middle of a tag:

```xml
<report>
    <summary>
        <metric name=
```

Claude's reply in the example picks up right there:

```xml
"total_revenue">$842,567.00</metric>
```

It carries on through `</report>` and does not restate the prefilled opening, so the whole document is the prefill followed by the reply.

The pattern is unavailable on Claude 4.6 and later models and Claude Mythos Preview. Those call for system prompt instructions, or structured outputs where supported.